**Q: I'm new to MCP webhooks. Does the Events extension claim any HTTP-level names that I should avoid reusing in my own service?**

Yes, two of them. SEP-3415, the Model Context Protocol (MCP) Events extension proposal created 2026-10-05 (status Final), reserves the HTTP header `X-MCP-Subscription-Id` and the well-known path `/.well-known/mcp-webhook-receiver.json` for the Events extension. That extension lets an MCP client subscribe to upstream events, and one of its delivery modes is webhook, where the client registers an `https` callback URL with `events/subscribe` and the server POSTs signed events to it. Leave that header name and that path to the extension, and don't assign them a meaning of your own.